# The official MCP Registry and the group behind it

The Model Context Protocol (MCP) has an official registry: an open catalog and API for publicly available MCP servers. Its purpose is to let three kinds of consumers discover, evaluate, and install servers with confidence. Those consumers are MCP clients, end users, and sub-registries, which further distribute the server metadata.

The MCP Registry Working Group builds and maintains this registry. Four things belong to the group:

1. The registry service itself.
2. The `server.json` schema, the standardized format in which a server is described.
3. The registry API specification.
4. The sub-registry ecosystem.

The service is hosted at `registry.modelcontextprotocol.io`. The Working Group answers for its operation, reliability, and evolution, and that duty includes uptime, monitoring, and incident response.

The word "registry" can mislead developers who think of package registries, from which software is downloaded. The MCP Registry is a metadata catalog and not a package registry. Hosting MCP server code or binaries is outside its scope, and so are distributing and executing them. A client that looks up a server at `registry.modelcontextprotocol.io` receives a description of that server. The code has to come from somewhere else, and the registry does not run it on anyone's behalf.